**On-call checklist: before escalating a server-side fallback problem**

Use this list when a Claude API request that sets the beta `fallbacks` field behaves unexpectedly. The field belongs to server-side fallback, which passes a refused request to another model.

1. **List the models that ran.** Open `usage.iterations` in the response. It names each model that ran, from first to last, so it shows whether a second model was tried.

2. **Note why each model declined.** The response's `fallback` blocks give the category of every refusal. Read them alongside the iterations.

3. **Confirm the targets are permitted.** Retrieve the requested model with `GET /v1/models/{model}` and include the `server-side-fallback` beta, for example `server-side-fallback-2026-07-01`, on that call. Compare the request's entries with the `allowed_fallback_models` field that comes back.

4. **Rule out a dropped beta.** A 400 `invalid_request_error` shaped like the one below points to a request that replays a `fallback` block from earlier in the conversation without sending the `server-side-fallback` beta:

   ```text
   messages.{i}.content.{j}: Input tag 'fallback' found using 'type' does not match any of the expected tags: {tags}
   ```

   Adding the beta back to the request resolves it, and no ticket is needed.

5. **Write to support with two items.** If the steps above leave the behavior unexplained, send the request ID together with the `stop_details` from the response.

A short ticket might read: "Our request to `claude-sonnet-5-5` set `fallbacks` and still returned a refusal. The request ID and the `stop_details` value are pasted below."